**Q: A Cowork scheduled task ran in the cloud this morning, but my `created_at` query for today shows no new session. Don't runs each get their own?**

Not always. A cloud run of a Cowork scheduled task can start a new remote session or continue an existing one. When it continues one, that session's `created_at` in the Compliance API still shows when the session began, not when the run took place, so a query limited to today can miss it.

Ownership offers another way in. Every run takes place in a session with the same owner as the task. If a user created the task in Cowork, those sessions are user-owned, and a `user_ids[]` filter naming that user on `GET /v1/compliance/apps/sessions/remote` (Claude Enterprise only) matches them.